Long policy documents fill a research analyst's week, and he doubts that an AI tool has anything to offer someone who mostly reads. His manager would like to know what persuaded people with similar workloads elsewhere. Anthropic's Jamf case study points to a demonstration on a long file. At Jamf, which rolled out Claude Enterprise across the company, heavy document loads were a close second to communications drafting as a trigger for converting skeptics. When employees with compliance reviews or policy research saw Claude process a 40-page document in seconds, the conversation shifted quickly. The case study also notes that Claude's context window proved significant at Jamf for use cases involving large documents and technical content.